**I'm new to this. I have a personal access token for an MCP server and want to keep it in an Anthropic vault using Terraform. Is `token_wo` where it goes?**

Yes. In the `anthropic_beta_vault_credential` resource of the Anthropic Terraform provider, `auth.static_bearer.token_wo` holds the static bearer token to send to the MCP server, such as an API key or a personal access token. It is a String marked both sensitive and write-only. A write-only argument is never stored in Terraform state or shown in plan output, and setting one needs Terraform 1.11 or later. Within the resource, the block looks like this:

```terraform
auth = {
  static_bearer = {
    token_wo         = "bearer_exampletoken"
    token_wo_version = 1
    mcp_server_url   = "https://example-server.modelcontextprotocol.io/sse"
  }
}
```